**`any` and `tool` return 400 on these Claude models**

The `any` and `tool` types of `tool_choice` force a tool call in the Claude Messages API: `any` to one of the provided tools, `tool` to a named one. Both return a 400 error on these models:

* Claude Opus 5.6 and Claude Opus 5.5
* Claude Sonnet 5.6 and Claude Sonnet 5.5
* Claude Fable 5.2 and Claude Fable 5.1
* Claude Mythos 5.2 and Claude Mythos 5.1

For any model on this list, leave `tool_choice` at its default, `auto`, and write in the prompt when the tool should be used.